Away from her usual machine, Ingrid is working in a Claude Code cloud session and wants Claude Code to draft the list of repos, buckets, and domains that auto mode's classifier should trust. The command answers with one line:

```
/auto-mode-setup isn't available in this environment.
```

That is what `/auto-mode-setup` prints in a cloud session. It differs from `Unknown command: /auto-mode-setup`, which points to causes such as an outdated version or the first session after an install. Ingrid should run the command in an interactive session in her terminal instead. There it drafts `autoMode.environment` entries from her project and recent sessions in it, and writes them to `~/.claude/settings.json` if she accepts.

Her terminal install must meet the minimum: v2.1.228 on Pro, Max, Ultra, or Team (v2.1.233 on native Windows), or v2.1.283 on Enterprise or with a Claude Console API key.